Sofia's MCP server keeps rejecting her requests as unauthorized, and she needs to see exactly which credential her client sent. In the request log she finds only a row of dots where the value should be, so she considers adding temporary logging to the server to print it.

That detour is unnecessary in MCP Inspector v2. In the Network tab, credentials are masked, not removed. The log keeps values as they were sent, and credential headers and bodies display as `••••••••` behind a **Reveal** toggle. Sofia can open the failing request, switch on **Reveal** and compare the real value with what her server expects.

The same design carries a caution. The dots hide the value from view only, and the credential is still in the log. Anyone who can use her Inspector session's Network tab can reveal it the same way.